A Claude Code user may want to find and summarize material spread across Jira, Compass and Confluence, or to create a new issue or page by describing it in natural language. Both tasks are named as key capabilities in the Claude marketplace listing of the plugin called Atlassian MCP, which works with Atlassian Cloud products.